Kenji works on the data team of a retail chain whose infrastructure runs on Google Cloud, and the company reaches Claude through Claude Platform on Google Cloud. For quick experiments he has been writing throwaway scripts, because he assumed that Anthropic's command-line tool would not work with his company's setup.

That assumption is out of date. The Anthropic CLI, run as `ant`, gained support for Claude Platform on Google Cloud in version 1.39.0, released on 2026-10-07. The support was added to the CLI itself, so the same `ant` tool can serve his terminal experiments. Before trying it, Kenji should confirm that the copy on his machine is version 1.39.0 or newer, since earlier releases came before this support, and update it if it is older.